**403 with `sandbox_egress_restricted` on Workspace archive**

*Got a 403 archiving a Workspace via the Claude API. Body mentions `sandbox_egress_restricted`. Real error code?*

It is. `sandbox_egress_restricted` is one of the error codes that the Claude API's Archive Workspace endpoint, `POST /v1/organizations/workspaces/{workspace_id}/archive`, can return, and it is paired with HTTP status 403. You will find it in the response body as the value of `error.details.error_code`.

To detect this case in code, check that field for the string `sandbox_egress_restricted` instead of relying on the 403 status alone, because the endpoint can also return the general HTTP errors that apply to any method. The endpoint's other specific code, `storage_attached_during_archive`, uses a different status, 409.